# Decision guide: what happens to each port marker

The post-parity burndown prompt (`prompts/06-post-parity.md`) in Anthropic's Claude Code Migration Kit assumes that a language port shipped bug-for-bug, and that whatever it put off is recorded in `BUG(port)`, `TODO(port)` and `PERF(port)` markers in the code. Claude must sort every marker into one of two classes and give one line of reasoning for each call.

**If the call is "document and close":**

- The resolution is written next to the marker.
- The marker comes out in one reviewed change.

**If the call is "fix now":**

- The fix ships as its own flagged change. The rule is "one marker, one change".
- The change re-runs the parity referee, which is the prompt's name for the parity check.
- It has to prove that the marked defect is the only behavior that changed.

**If a fix moves any other output:**

- The prompt counts it as two changes.
- It is also a failed review.

**If the same kind of marker keeps appearing:**

- The prompt calls a recurring marker pattern "a rulebook indictment", meaning that the repetition counts against the migration's rulebook.
- Claude queues an amendment to the rulebook for the user.

The two classes differ mainly in the burden of proof. A document-and-close marker ends with a written resolution and a reviewed removal. A fix-now marker ends with a behavior change, so it needs parity evidence showing that the change stayed within the one defect that the marker named.